The thresholds file of the growth-pulse skill, in Anthropic's small-business plugin, closes with a note on applying its green, yellow and red cutoffs: "Thresholds set the status color. They do not write the finding." The cutoffs are for deciding what deserves attention, after which the cause should be investigated. As an illustration, the file calls "Win rate is yellow" not useful, and contrasts it with a finding that states how far win rate fell and traces the drop to a specific lead source.